Farm consultants use a chat tool that orders fresh satellite analysis of a field, a job that can take ten minutes. When the analysis finally comes back and the app sends it to Claude, the Messages API answers with a 404.

The app combines async tools with a message thread. A message thread is a beta feature (the `thread` field on `POST /v1/messages`, with header `message-threads-2026-08-12` on every request) that stores the conversation so later requests send only new messages. It is short-lived and expires 5 minutes after its last request. A call that runs for minutes can outlive it, and the continue request carrying that call's late result then returns the 404.

The fix is a replay. Send the full conversation from the app's own copy, including the result, with `"thread": {"type": "create"}`.